A Python developer at a veterinary supply shop has sketched a long chain of if-statements, one branch for each web action Claude might request while comparing distributor catalogs. Before building it, she should look at what the SDK provides.

In Python and TypeScript, the starting point for browser use is the SDK's browser toolset class. The tool runner can drive that class, so the developer doesn't handle each call by hand. Details are at `https://platform.claude.com/docs/en/agents-and-tools/tool-use/browser-use-sdk.md`.

Beta status differs between the layers. The SDK class is in beta, while the underlying Claude API tool, `{"type": "browser_toolset_20260801"}`, needs no beta header. Handling the calls manually remains possible. Either way, browser use runs on Claude Opus 4.8 and later, Sonnet 5 and later, Haiku 5.5, and Fable and Mythos models, and not in Managed Agents.